# Which part of the email-agent listeners handles which need

The email-agent demo in the anthropics/claude-agent-sdk-demos repository describes listeners, which are TypeScript scripts that watch for events such as incoming email. This guide matches common needs to the part of the listeners design that serves them.

**A new rule for handling mail.** The user asks the agent in ordinary language, for instance "Let me know immediately when boss sends urgent emails". With the Write tool, the agent adds a file such as `boss-urgent.ts` to `agent/custom_scripts/listeners/`. The file must export both `config` and `handler`.

**Giving listeners access to mail and a way to report.** This is settled in the constructor of `EmailSyncService`, the class that syncs email. It imports `ListenersManager` from `../ccsdk/listeners-manager` and supplies an `EmailAPI` instance and a notification callback:

```typescript
this.emailApi = new EmailAPI();
this.listenersManager = new ListenersManager(
  this.emailApi,
  (notification) => this.broadcastNotification(notification)
);
```

**Talking to the frontend.** Three WebSocket message types exist, and the purpose decides the choice:

- A listener was triggered: `listener_notification`.
- Clients need to learn the active listeners: `listeners_update`.
- A client wants a listener enabled or disabled: `listener_toggle`, sent to the server.

**Telling clients what is active.** The broadcast has the shape `{ type: "listeners_update", listeners: ListenerConfig[] }`, where `ListenerConfig` is the type of the `config` object that each listener exports.

**Letting the user switch listeners on and off.** The `ListenersPanel` component in `client/components/ListenersPanel.tsx` takes an array of `ListenerConfig`. Each row shows a name, an optional description and an Enabled/Disabled button. Pressing the button sends a `listener_toggle` message through `ws.send(JSON.stringify(...))`.